Casts and type-checker suppressions are ruled out as a way to get dynamic workflows for Claude Managed Agents (beta) through an older Claude SDK. This covers the `multiagent_20261001` block, which enables workflow runs on an agent, as well as the `workflow_run.*` events. The first remedy is an SDK upgrade, to 1.13.0 or later for Python. When the project stays on its old release, or when no release carries the types yet, the request is built with cURL or with `ant`, and a note is left to upgrade the SDK.